**When an admission policy blocks Secret patches**

A GKE cluster's admission policy may reject changes to Secrets while self-hosted Claude Managed Agents sandboxes are moving to Agent Sandbox `v1beta1`. In that case, shorten the list of resources being patched from `pvc,secrets,pods,services` to `pvc,pods,services`. Each later deletion of a pre-move sandbox then needs cleanup of the Secrets prefixed `<sandbox-name>-nonce`; without it, the session gets no new sandbox. The list to edit is in step 6, the loop that updates owner references.